Nobody's backend code touched the fertilizer-schedule note, yet the text changed overnight. The developer of this greenhouse-monitoring product checks her API logs, finds no update call, and wonders whether the change left any trace.

It did. In Claude Managed Agents, a memory store (public beta) attached to a session through `resources[]` is mounted in the container as a directory, and the agent edits it with ordinary file tools. Such an agent-side write produces a memory version, an immutable `memver_...` snapshot, with `operation` set to `"modified"`. That is the same value a host-side `memories.update` records, so agent edits and API edits appear in one history.

She lists the modifications with the Python SDK:

```python
for v in client.beta.memory_stores.memory_versions.list(
    store.id, memory_id=mem.id, operation="modified"
):
    print(f"{v.id}: {v.operation}")
```

Each version's `created_by` actor object records who made the change.